**What can an agent actually do through Perseus Vault's tools, and how many are there?**

Perseus Vault, a memory plugin on the Claude marketplace, exposes 122 canonical MCP tools. They fall into five areas: entity storage, hybrid search, knowledge-graph traversal, a journal audit trail and state management. The hybrid search combines two methods, FTS5 and dense vector search. In terms of day-to-day operations, the tools let an agent remember, recall, search and link entities, and they include a bi-temporal journal together with an audit trail. All of this serves the plugin's goal of giving Claude durable memory across sessions.